To separate the events that carry a case from those that only fill out the record, a litigation timeline can grade every entry against the case theory. An event that completes the picture but will stay out of the brief gets ⚪ Background. One that supplies context, shows a pattern, or backs a secondary argument gets 🟡 Relevant. An event belonging to the pivot fact, or to a key fact that helps or hurts the client, gets 🔴 Key. This three-tier scheme comes from `/chronology`, a skill in the litigation-legal plugin of Anthropic's claude-for-legal repository.